Mei writes tooling for a publishing company. Her Python app can already show editors which templates the company's server offers, but picking one does nothing yet. She needs to fetch the chosen template with the editor's document filled in.

The templates are prompts on an MCP (Model Context Protocol) server, and the missing piece is a `get_prompt` method in her Python MCP client. It passes the prompt's name and a `dict[str, str]` of arguments to the session, then returns the `messages` field of the result:

```python
async def get_prompt(self, prompt_name, args: dict[str, str]):
    result = await self.session().get_prompt(prompt_name, args)
    return result.messages
```

Both the keys and the values in `args` are strings. For a "format" prompt that expects a `doc_id` parameter, Mei passes a dictionary with a `doc_id` key holding the document's ID.